A `WARN` on a drop reason during a preserved-thinking replay signals a value outside the three known ones, which are `organization_binding_mismatch`, `model_binding_mismatch` and `prefix_binding_mismatch`. The flag comes from `drop_block_probe.py`, the script that replays captured conversations against the Claude API. New values are expected as further checks arrive. Your own application code should simply ignore entries with an unfamiliar `type` or `reason` when it reads the Messages API's thinking-block report, the `input_transformations` array returned under the beta header `thinking-binding-controls-2026-08-01`.